`authorization_token` is marked optional on the `github_repository` resource, the entry that mounts a repository in a Claude Managed Agents (beta) session, but a private repository cannot be cloned without it. The failure comes late: the session is created first, and the clone fails afterward. When you supply a GitHub token for a private repository, it must have the `repo` scope, which is the scope required for cloning private repositories.